**Steps of the Claude Desktop migration to Claude Enterprise**

The migration of Claude Desktop from a cloud provider to Claude Enterprise has five steps for the administrator:

1. Check what is migrated and which security controls stop applying.
2. Prepare the computers and the organization's settings.
3. Change the configuration, on a few computers first.
4. Send users the steps each of them follows.
5. Check that each computer has finished migrating.

The first step matters because the cloud provider's controls don't apply in Claude Enterprise.